A warehouse assistant lets Claude check stock levels and look up suppliers. Its developer maintains a long switch statement that works out which function Claude asked for, calls it with Claude's arguments and sends the answer back in another request.

The Anthropic TypeScript SDK includes helpers for creating and running tools in the Messages API, where a tool is a function the model can ask to have called. The method `client.beta.messages.toolRunner()`, which sits in the SDK's `beta` namespace, takes over the dispatching. It passes the inputs that the chosen model generates to the right tool, and it passes the tool's result back to the model.

Each tool's input can be described with a Zod schema or with a JSON Schema. The developer defines the stock and supplier tools in either format, lists them in the `tools` parameter of `toolRunner()` and removes the switch statement.